**Q: We log scrap in boxes of 12 but cost parts per piece. Surely the Claude for Manufacturing report multiplies by 12 and moves on?**

It doesn't convert. Under the daily-production-report skill, scrap recorded in `box12` against a standard cost per `each` has no dollar figure until the plant says what a box holds. The quantity is reported in its own unit, the dollar cell is marked "unpriced — unit conflict," and the conflict is named. The skill also forbids pricing it two ways, such as "$5,465 if singles, $65,584 if boxes of 12", because both numbers are guesses and the larger one is the one that gets repeated. The plugin's `data-consolidate` skill applies the same rule at the join.